**What actually triggers a Cloud KMS key being marked as retired in EFS data controls? I assumed it was my update call.**

The trigger is EFS's own usage. For Enterprise Frontier Safeguards (EFS, in beta) on Google Cloud, an old key moves into `retired_keys` in the project's data controls only after EFS stops using it for new data, so it may not be listed right after you replace, remove or turn off the setting.

The field name depends on the SDK: `retiredKeys` in Java and PHP, `RetiredKeys` in C# and Go. Keep the key working in Google Cloud with the access you granted, both before it is listed and afterward until its `expires_at` time, since Anthropic needs it for data already stored.